An IT support technician, Kwame, has three tickets with the same complaint: people running Claude Code on Amazon Bedrock over the company VPN see AWS sign-in tabs open again and again. He wants to explain the cause before he recommends anything.

This is an authentication loop involving AWS SSO (single sign-on) and the `awsAuthRefresh` setting in Claude Code's settings file. It can occur when a corporate VPN or a TLS inspection proxy interrupts the SSO browser flow, leaving the AWS credentials expired. When a later request finds them still expired, Claude Code re-runs `awsAuthRefresh`, and that run opens another tab.

Kwame tells affected users to remove `awsAuthRefresh` from their settings file and to run `aws sso login --profile=your-profile-name` in the shell, with their own AWS profile name, before starting Claude Code.